Recompaction of an already compacted Claude API conversation uses the same `compaction` field as the first round (beta `compact-2026-09-04`). Send it on a request whose history opens with the current `compaction` block:

```json
"compaction": {"type": "summarize"}
```

Once the response delivers a new block, discard the old one and send only the newest on all later requests. The request that carries the `compaction` field must leave out `context_management`, since the two do not belong in the same request.